Each time a webinar begins, Aisha's server receives Zoom's notification, spins up its transcription workers, and only then replies. Lately she has seen the same notification arrive more than once and a second stream attempt follow it.

The RTMS 5-Minute Preflight Runbook in the partner-built Zoom plugin (anthropics/knowledge-work-plugins) describes the handling pattern for webhooks in Zoom RTMS, its term for backend-first media ingestion. A handler should respond `200` immediately and do heavy work asynchronously. It should also verify the webhook signature if a secret token is configured. The reason given is that slow webhook responses can trigger retries and duplicate stream attempts, which matches what Aisha sees.

She should send the `200` right away, move the worker startup into asynchronous processing, and confirm that signature verification is in place if her app has a secret token configured.